By when must the setup be finished if you want to give your customers zero data retention (ZDR) on Claude? Finish it ahead of making the offer to any customer on the covered models. More time exists only where Anthropic has named a later date, and that date holds just for the model it was given for. Don't assume it postpones everything, because acceptance of the terms might be required sooner. These rules form the deadline for end-customer ZDR setup.